To avoid holding a large file in memory, a drone-mapping company's script reads it in pieces and wants to send those pieces unchanged through the Claude client's generic request methods. The question is which argument takes them.

In version 1.x of the `anthropic` Python SDK, the low-level methods `client.get`, `client.post`, `client.put`, `client.patch` and `client.delete` treat `body=` as data to serialise to JSON, every time. That makes it the wrong place for a payload that must travel as is. Raw `bytes`, and iterators used for streaming uploads, go through `content=`:

```python
def chunks(path):
    with open(path, "rb") as f:
        while piece := f.read(65536):
            yield piece

client.post("/v1/example", content=chunks("survey.bin"), cast_to=httpx2.Response)
```

Here `/v1/example` stands in for the real path. Code from 0.x that passed raw `bytes` as `body=` breaks on 1.x and needs the same change.